A marketing team added Claude to their campaign-planning channel in Slack last week. Now they want it to have more access than the rest of the workspace gets, and their Claude Tag admin, Lena, wonders whether she has to register the channel somewhere first.

No registration is needed. In the Claude Tag settings at `claude.ai/admin-settings/claude-tag`, channels that Claude was added to appear on the **Channels** tab automatically, each listed under its workspace. A row shows one of three labels: the name an admin gave the channel's page, the channel's name in Slack, or the raw channel ID.

To go beyond the workspace baseline, Lena opens the channel's page and selects **Add > Bundle** under **Claude's access**, then picks a bundle, which is the unit of access that admins attach to workspaces and channels. The change takes full effect in new threads.